**One set of findings, two kinds of reader**

An in-house lawyer at a manufacturer is three weeks into reviewing an acquisition target's documents. Her chief executive wants a few paragraphs on where things stand, while the associates doing the review need every detail. She doesn't want to write both versions from scratch.

The deal-team-summary skill handles this. It belongs to the corporate-legal plugin, also called the Corporate Counsel Plugin, in Anthropic's GitHub repository anthropics/claude-for-legal. The skill aggregates M&A diligence findings, meaning the issues found while reviewing a target company, into a deal team briefing "at the right altitude for the audience." Leadership receives an exec summary and the team receives a working summary. Both versions draw on the same accumulated findings. As with all output from the plugin, each brief is a draft for attorney review.